A podcast transcript summarizer has the string `claude-opus-4-8` in its configuration file. During code review, a teammate asks what kind of name that is and how one refers to a fixed version of a model. The author has been guessing from the look of other model names.

Claude Platform answers such naming questions on its "Model IDs and versioning" page, https://platform.claude.com/docs/en/about-claude/models/model-ids-and-versions, which explains how Claude model IDs, aliases, and pinned snapshots work. The author should settle the review comment there.

A model ID is the string that identifies a model on a platform, and it can vary by platform. Claude Opus 4.8 is `claude-opus-4-8` on the Claude API, Microsoft Foundry and Claude Platform on AWS, `anthropic.claude-opus-4-8` on Amazon Bedrock, and `global.anthropic.claude-opus-4-8` on Amazon Bedrock (bedrock-runtime).